A travel planner asks Claude to look up this weekend's festivals in a city and return them as a tidy list for the itinerary screen. The developer's code grabs the first piece of text in the reply. Sometimes that piece turns out to be a sentence about searching, or JSON written before the search finished.

The request combines two Claude API features: JSON outputs, set through `output_config.format`, and a server tool, in this case web search. With server tools, a response can contain several `text` blocks. An earlier one can hold JSON or text that Claude wrote around a tool call. The JSON to use is in the last `text` block.

The developer changes the code to go through the response's content, keep the blocks whose type is `text`, and parse only the final one. An earlier block that parses cleanly is still the wrong one to read.